**Two Claude deployments at Morgan Stanley, compared**

Anthropic reported on December 18, 2026 that Morgan Stanley was using Claude-powered agents in its own finance function and in Morgan Stanley Fund Services (MSFS), its business that runs back-office operations for hedge funds. The two efforts address different problems and, at that date, used different models.

| | Finance | Morgan Stanley Fund Services |
|---|---|---|
| Problem | At each monthly close, some records don't match, and controllers (finance staff) trace information across multiple systems to learn why. | Client-specific rules and exceptions add steps to the workflows that teams navigate each day. |
| What agents do | One agent helps investigate these differences, known as breaks. | Agents can help handle the rules, investigate exceptions, and work through complex processes. |
| Model | Claude Sonnet 4.6, with a planned move to Claude Opus 5.5 | Claude Opus 5.5 |
| Scope reported | 18,000 breaks processed in the first month of use | Daily reconciliations, monthly net asset value (NAV) processes, investor servicing, financial reporting, and tax |

The model difference was expected to narrow. Morgan Stanley planned to move the finance agent from Claude Sonnet 4.6 to the more powerful Claude Opus 5.5, the model behind the agents that MSFS was embedding.

The motives also differ. In finance, the Claude Sonnet 4.6 agent processed those 18,000 breaks across multiple systems to investigate them and identify their causes. At MSFS the pressure comes from complexity: administering hedge funds typically takes more manual work as the funds grow more complex, and MSFS was using agents to take on that work and serve clients faster as they grow.